**Uploading a byte array as a file, Anthropic Java SDK**

*My service generates text in memory. What's the way to upload those bytes as a file?*

Wrap the bytes in a `ByteArrayInputStream` and hand that to `MultipartField`, the class through which the Anthropic Java SDK accepts files. The builder is typed as `MultipartField.<InputStream>builder()`. Set a name with `filename` and a media type with `contentType`, and pass the result to `FileUploadParams.builder().file(...)`. In this code, `client` is your `AnthropicClient`:

```java
import com.anthropic.core.MultipartField;
import com.anthropic.models.files.FileMetadata;
import com.anthropic.models.files.FileUploadParams;
import java.io.ByteArrayInputStream;
import java.io.InputStream;

FileUploadParams params = FileUploadParams.builder()
    .file(
        MultipartField.<InputStream>builder()
            .value(new ByteArrayInputStream("content".getBytes()))
            .filename("document.txt")
            .contentType("text/plain")
            .build()
    )
    .build();

FileMetadata fileMetadata = client.files().upload(params);
```